**Reviewing the other side's draft without switching applications**

When a counterparty sends its paper, a lawyer may want it checked against the team's playbook, with every proposed edit recorded as a tracked change, while staying in the document. Anthropic's Claude for legal teams supports this by placing Claude inside Word and Outlook, so the review happens in the same tools that the team uses for drafting and negotiation.